Nobody at the translation agency can find the laptop that held last spring's build of the glossary add-on, and a developer needs those exact files to compare against a fix. Because the agency runs on Claude Enterprise, the version endpoints of the Plugins API can retrieve them.

The developer starts with `GET /v1/organizations/plugins/{plugin_id}/versions`, which returns the plugin's version history. A call to `GET /v1/organizations/plugins/{plugin_id}/versions/{version}` confirms the right one, and `GET /v1/organizations/plugins/{plugin_id}/versions/{version}/content` downloads that version's files. All three reads accept an Enterprise Admin API key with the `read:plugins` scope.

Once the fix is ready, `POST /v1/organizations/plugins/{plugin_id}/versions` uploads it as a new version, and that call accepts `write:plugins`. Choosing which version members are served is done at a different endpoint, `POST /v1/organizations/plugins/{plugin_id}`.